`checkPermissions` is a function in the Web SDK Embedding guide of the Zoom plugin for Claude that reports the current camera and microphone permission state. It queries each permission through `navigator.permissions.query` and returns the two `state` values, each of which is 'granted', 'denied' or 'prompt'.

```javascript
async function checkPermissions() {
  const camera = await navigator.permissions.query({ name: 'camera' });
  const microphone = await navigator.permissions.query({ name: 'microphone' });
  
  return {
    camera: camera.state,      // 'granted', 'denied', 'prompt'
    microphone: microphone.state
  };
}
```